**Everything that keeps `/workspace` files safe from cleanup on Compose**

*Can somebody list what I must do so idle cleanup can't run during my Docker Compose rollback of self-hosted Claude Managed Agents?*

Idle cleanup deletes a session's `/workspace` files after a set idle time. Disabling it takes an edit and a command.

Write down any current value from the new `.env`, then put this line in the old and the new `.env`:

```bash
CMA_SANDBOX_WORKSPACE_KEEP=0
```

Add it where it's absent, because a missing line leaves the default limit of 7 days. The line is safe on a release without idle cleanup.

Before the redeploy, also clear the variable from your terminal, since a value there overrides the `0` in `.env`:

```bash
unset CMA_SANDBOX_WORKSPACE_KEEP
```